Halfway through planning a charity race, an event company's agent tried to check the volunteer roster, and the session came to rest with the stop reason `requires_action`. The developer waited an hour, hoping it would resume.

Waiting alone won't help. In Claude Managed Agents (beta), the roster check is a custom tool, one that the developer's own code must run. It was declared on the agent, but the worker in the self-hosted sandbox answers only tools registered with it, and nobody registered this one. When no worker or client serves a declared tool, the session pauses with `requires_action` and stays paused until something posts the result.

To get the session moving, something has to post the matching `user.custom_tool_result` event. To stop the pause from recurring, register an implementation under the same tool name with the worker, or serve the tool from a client.